**Building Phished simulation templates and branded content from Claude**

When a user wants a new simulation template or landing page in their Phished tenant without leaving Claude, the matching tools are `create-simulation-template` and `create-landing-page`. An email branding template is made with `create-email-branding-template`, and a button response with `create-button-response`. These four content-creation tools act on the user's own Phished environment and belong to the Phished connector, which is listed in the Claude Marketplace on claude.com.